Batching independent tool calls throughout a lengthy agent loop calls for a repeated instruction on one model, Claude Fable 5.1. Each time a round of tool results comes back, the application sends the request for parallel tool calls again. The timing is therefore tied to tool results, once per round. The vehicle for that recurring instruction on the Claude API is a turn-scoped system message.